**On-call runbook: spike in denied tool calls (Go service)**

*Alert:* the rate of `"deny"` outcomes from our Claude Managed Agents (beta) sessions has jumped.

**Where the data is.** Events of type `agent.tool_use`, `agent.mcp_tool_use` and `agent.custom_tool_use` record a permission check whatever the policy is. The API fields `evaluated_permission`, `evaluation`, `reason_code`, `is_error`, `permission_policy` and `configs` are `EvaluatedPermission`, `Evaluation`, `ReasonCode`, `IsError`, `PermissionPolicy` and `Configs` in the Go and C# SDKs. Colleagues on Java or PHP see `evaluatedPermission`, `reasonCode`, `isError` and `permissionPolicy`.

**Sort the denials into three groups.**

1. *Evaluation type `auto`, reason `indeterminate`.* The server, which checks each call under the `auto` policy, denied these without reaching a determination. Check first whether the organization is out of credits or at a spend limit.
2. *Evaluation type `auto`, reason `high_risk`.* The server judged these calls high-risk. Read each call's `input` to see what the agent attempted. The client cannot override such a denial. The session is still running, and the agent was sent an error tool result (`IsError` true) with the content `Permission to use {tool_name} has been denied.`
3. *No evaluation object.* The agent named a tool that is not enabled in the session, and the server refused it without evaluating any policy. Compare the event's tool name with the session's tool configuration.

**Amazon Bedrock caveat.** On Bedrock, `agent.custom_tool_use` events carry `evaluated_permission` only if one of the agent's custom tools sets a `permission_policy`. If none does, those events have no outcome to count, so check that the dashboard is not filing a missing value under denials.